A Claude Managed Agents (beta) agent can lose its `agents` list and end up with `subagents` and `workflows` turned on after an update meant only to remove its advisor model. This happens because switching the type of the `multiagent` block replaces that block entirely, so those two members fall to their defaults, which are on. The trigger is sending `{"type": "multiagent_20261001", "advisor": {"type": "disabled"}}` to an agent whose type is still `coordinator`.